In "AI Fluency for Scientists," a Claude Academy course in beta, learners build three things. The first is a workspace where Claude already knows their research, so they can stop explaining it. The second is an agent that finds new papers in their field and reports to them every week. The third is a benchmark of five tasks that shows whether a new model is better at their own work.